**Q: After editing a tool in the healthcare plugin's documents server I get "agent terminated early: input_schema is invalid", yet the server starts fine and lists its tools. What's going on?**

One of the tool schemas is invalid. According to the contracts `verify` skill in anthropics/healthcare, the documents server's tool schemas must be JSON Schema draft 2020-12. The API validates those schemas at the moment an agent spawns, so that is where a bad one surfaces, with the message you saw. The skill says the problem never appears as a server error and never appears in a plain `tools/list` call, the MCP request that lists a server's tools. A clean start and a normal tool listing therefore tell you nothing about schema validity.